Priya is porting a small Python helper to TypeScript. The Python version opened one `ClaudeSDKClient` and sent it question after question, and she can't find the matching class to hold the conversation in the TypeScript package.

No such class exists. The TypeScript Claude Agent SDK has no session-holding client object like Python's `ClaudeSDKClient`. A session is the conversation history that the SDK writes to disk while the agent works, and TypeScript returns to it through an option. Priya makes the first `query()` call normally, then passes `continue: true` in the options of each later call. The SDK finds the most recent session in the current directory and resumes it, so she tracks no session ID.

```typescript
query({
  prompt: "Now refactor it to use JWT",
  options: { continue: true }
})
```

This suits an app that runs one conversation at a time. Returning to an older session takes its ID and the `resume` option.